The Merchkit plugin for Claude can enrich a product catalog at scale. Users create and update products and attribute values through it, either one at a time or in bulk. Merchkit's listing in the Claude marketplace adds that users can let Claude fill the gaps that make products invisible to shoppers and AI agents.